`train_ids` and `test_ids`, the ids that split eval cases into train and test sets, are the only required contents of `_state.json`, the state file used when hill-climbing a Claude-powered app on a fixed eval. Among the optional fields, `metrics` and `perf_fields` override what the report would infer from the data. `best.round` is 0-indexed, and 0 stands for the baseline. Here the best result came from the first round after the baseline:

```json
"best": {"round": 1, "test_score": 0.70}
```